The "Resilient Bot Checklist" in the Zoom plugin's Meeting SDK Linux scenarios guide (anthropics/knowledge-work-plugins) has two items on authentication. One says to handle authentication fallbacks in the order OBF → ZAK → password: the OBF token comes first, the ZAK token second, and the password last. The other says to keep authentication tokens fresh by regenerating them before they expire.